A customer success manager suspects a newly added category is absent from the chart she reports from. Filing a ticket would take days, so she simply asks in the open channel.

Anthropic's data team recounted how Claude Tag, its data analytics agent in Slack, handled this kind of question when allowed to read along and step in. A team member asked in a public channel whether a dashboard included a new usage category. Within 90 seconds, according to the team's August 13, 2026 article, Claude explained how the data was defined, confirmed the new segment was missing, proposed a fix, and drafted a PR, a proposed code change awaiting review.

A person checked the change before it went in. A data scientist reviewed and approved the PR, and Claude then merged it and refreshed the dashboard.